A language-tutoring app routes simple drills to `claude-haiku-4-5-20251001` and long essay coaching to `claude-opus-4-8`. The developer wants both kinds of lesson to send only the student's newest message and needs to know whether the models allow it.

Both do. Message threads, a Messages API beta (header `message-threads-2026-08-12`) that briefly keeps a conversation on the server, support these models:

- **Fable:** `claude-fable-5-2`, `claude-fable-5-1`, `claude-fable-5`
- **Mythos:** `claude-mythos-5-2`, `claude-mythos-5-1`, `claude-mythos-5`, `claude-mythos-preview`
- **Opus:** `claude-opus-5-6`, `claude-opus-5-5`, `claude-opus-5`, `claude-opus-4-8`, `claude-opus-4-7`, `claude-opus-4-6`, `claude-opus-4-5-20251101`
- **Sonnet:** `claude-sonnet-5-6`, `claude-sonnet-5-5`, `claude-sonnet-5`, `claude-sonnet-4-6`
- **Haiku:** `claude-haiku-5-5`, `claude-haiku-4-5-20251001`

`model` is a fixed field on a thread, so the app picks the model when a lesson's thread is created and gives drills and essay coaching separate threads.